Web search in Claude Tag runs on Anthropic's servers, so no network setting controls it, and a Bundle's domain entries (allow and block rules applied by Agent Proxy) don't cover it in an Anthropic-hosted environment. GitHub traffic is a second uncovered case with a different controller. API requests and Git operations on GitHub are governed by the repositories that Claude can use, and domain entries neither allow nor block them. The Claude Tag API, which manages domain entries, is a beta offered only to Claude Enterprise organizations.